**I'm new to this. I want my article reachable by people who have the link, but I don't want Claude pulling it into web search answers. Is that possible?**

The noindex robots meta tag does this. It is a rule that tells Anthropic's search partners not to index your content, which means they don't send it to Anthropic in response to a web search query. The content then won't appear in Claude outputs that use web search. The tag applies to all content types. Be aware that noindex doesn't make the page private: other web pages can still link to it, people can visit it through those links, and anyone with the link can open it directly.